The Default Attack Surface Reduction stage of the attack-surface-analysis skill, in Anthropic's Claude Security plugin for Claude Code, sets firm limits on how Claude works. Nothing of the target codebase is to be built or run, and Claude is told never to reach out to the internet for any reason. The stage also says it is not a bug-hunting stage. Individual vulnerabilities that turn up along the way are treated as a byproduct rather than the goal.